**Q: I've added the computer tool to my Claude request. Is that enough, or is there another piece?**

There is another piece. Claude's computer use requires a computing environment that can programmatically execute the actions Claude requests. Sending the tool schema, the description of the computer tool, tells Claude which actions it can ask for, but Claude only makes tool use requests. Something on your side has to receive a request such as a click, typed text or a screenshot and perform it. Anthropic's reference implementation meets this requirement with a Docker container running Firefox plus code that simulates keypresses and mouse movements, and it is available in the Anthropic quickstarts repository on GitHub.